**I'm designing a state machine for Claude Managed Agents previews. Should it reset per turn or per something smaller?**

Reconcile per model request. A turn opens with a single `session.status_running` event, so that event can't mark each preview cycle. With event deltas (beta) enabled and a turn that completes normally, every model request then produces this order:

1. `span.model_request_start`
2. `event_start`
3. the `event_delta` events
4. the buffered `agent.message`
5. `span.model_request_end`

On the wire, the preview events are interleaved with the connection's other buffered events, so your machine shouldn't assume that they are adjacent. It also needs a path for errored or interrupted turns, where the buffered message might never come but `span.model_request_end` still does.